# Exercise: find four faults in an MCP connector request

The MCP connector is a beta feature that lets the Messages API reach remote Model Context Protocol (MCP) servers. The Python SDK arguments below contain four faults. Try to find them before reading the answers.

```python
mcp_servers=[
    {
        "url": "http://example-server.modelcontextprotocol.io/sse",
        "name": "example-mcp",
    }
],
tools=[{"type": "mcp_toolset", "mcp_server_name": "example"}],
betas=["mcp-client-2025-04-04"],
```

## Answers

1. **`type` is missing.** Three strings are required in a server definition: `type`, `url` and `name`. For now, the only accepted value of `type` is `url`.
2. **The scheme is wrong.** The address has to open with `https://`. The `/sse` ending is not a fault, because SSE is a supported transport, as is Streamable HTTP.
3. **The names disagree.** A server's `name` is its unique identifier, and exactly one MCP toolset (an `mcp_toolset` entry in `tools`) must point to it. Here the toolset says `example`, which leaves `example-mcp` unreferenced. Adding a second toolset for the same server would break the rule as well.
4. **The version is deprecated.** `mcp-client-2025-04-04` names the previous version of the feature. The connector's feature metadata lists `mcp-client-2026-11-21` as its beta header.

The absent `authorization_token` is not on the list, since that field is optional. A complete definition that does include a token, followed by its toolset, reads:

```json
{"type": "url", "url": "https://example-server.modelcontextprotocol.io/sse", "name": "example-mcp", "authorization_token": "YOUR_TOKEN"}
```

```json
{"type": "mcp_toolset", "mcp_server_name": "example-mcp"}
```